The draft database schema for a grant-writing assistant gives each nonprofit client several Anthropic-side records, one per department, and has no column for their identifiers. Its author assumes that a client found on Anthropic's qualifying list is already covered.

Enterprise Frontier Safeguards (EFS) on Claude Platform works differently. The platform creates a single user profile for each customer and marks it as eligible. The mark is necessary because a place on the eligibility list doesn't give EFS approval. The user profile ID is then stored with the platform's customer record, so the schema needs one profile per nonprofit and a column for that ID.

One exception changes the count: a customer who serves Claude to their own customers needs two user profiles instead of one.